Nhung Ho, Vice President of AI at Intuit, described the emotional side of tax filing in Anthropic's Intuit case study. "There is a lot of fear associated with doing your taxes because you're worried about unintentionally making a mistake," Ho said. The executive then stated Intuit's goal: "We want to build experiences that help our customers feel much more confident at every step."